The CMS Coverage connector for Claude, which searches Medicare Part B coverage policies, includes four national coverage tools. `search_ncds` finds National Coverage Determinations (NCDs), the official nationwide coverage policies. `search_nca_cals` tracks coverage analyses and letters. `search_medcac_meetings` searches advisory committee discussions, and `search_technology_assessments` searches clinical evidence reviews. Regional policies are handled by a separate group of local coverage tools in the same connector.